Organizations holding an existing Anthropic commitment have the option of putting it toward Higgsfield AI, which is sold through the Claude Marketplace. Higgsfield AI turns creative briefs into videos, images, and ads, and its marketplace listing suggests getting in touch with the team to work out which purchasing path fits the organization.